# Rebuild, copy or recreate: a decision guide for the computer-use-demo container

While testing edits to the computer-use-demo in Anthropic's claude-quickstarts repository, you need a way to get new code into the running `cu-verify` container. The demo's `verify` skill describes the options and the conditions attached to each.

**Rebuild the image when a build is acceptable.** `docker build . -t computer-use-demo:verify` is slow only when cold, taking several minutes for apt, LibreOffice and a pyenv Python compile. Since the `requirements.txt` layer has its own cache, a change confined to source files rebuilds in seconds.

**Copy files in when no browser session has run yet.** You can skip the build and overwrite the sources baked into the image:

```sh
docker cp computer_use_demo/. cu-verify:/home/computeruse/computer_use_demo/
```

Timing decides whether this works. The copy has to land before the first browser session compiles the script, because after a session has run, Streamlit's file watcher does not notice files replaced through `docker cp`.

**Recreate the container when a session has already run.** Remove it and start it again with the same settings the skill uses at the outset: the API key, a `WIDTH` of 1024, a `HEIGHT` of 768 and three port mappings.

```sh
docker rm -f cu-verify 2>/dev/null
docker run -d --name cu-verify \
  -e ANTHROPIC_API_KEY=$ANTHROPIC_API_KEY -e WIDTH=1024 -e HEIGHT=768 \
  -p 18501:8501 -p 18080:8080 -p 16080:6080 computer-use-demo:verify
```

**Avoid `docker restart`.** A restarted container runs into a stale X lock and fails with `tint2: could not open display`, which is why the skill calls for recreating it instead.